**Agent or plain Bash for kicking off each round's eval in `/claude-api hillclimb`?**

Plain `Bash`. Hill-climbing is the loop where Claude changes an app, re-runs a fixed eval and repeats, and each round's runner should be launched as the eval command itself in a single `Bash` call with `run_in_background: true`. Don't wrap it in an `Agent` subagent.

The reason is duration. One eval run can take anywhere from minutes to hours, and the user shouldn't have to sit through it. With the command in the background, the conversation stays open for questions, and a completion notification arrives when the runner exits. Give the call a `timeout` that covers the run. The exception is a one-shot headless `-p` run, where the eval has to run in the foreground.